# Worked example: two laptops, one error card, two different paths

An IT team runs Claude Desktop 4.4212.0 on single-user Windows laptops. For SSH remote sessions, it intends machine policy (`HKLM\SOFTWARE\Policies\Claude`) to name a per-user copy of Git for Windows as the OpenSSH client:

```text
sshTransport  = system-openssh
sshClientPath = %LOCALAPPDATA%\Programs\Git\usr\bin\ssh.exe   (REG_SZ)
```

Dana and Omar both report the card "Ask your IT team to fix the configured SSH program". The technician asks each of them to select **View details** and read out the `Claude needs:` line. Neither card has one, so the `ssh:` line is the next thing to read.

**Dana's laptop.** The `ssh:` line holds a path under Dana's own profile, with no `%LOCALAPPDATA%` in it. A path without the variable means that there is no `.exe` file at that location for this user. On this laptop the `LOCALAPPDATA` environment variable had been pointed at another drive, and Git was installed there. Claude Desktop looks in `AppData\Local` under the user's profile folder no matter where `LOCALAPPDATA` points, so it never saw that copy. The technician installs the client under the profile folder.

**Omar's laptop.** Here the path begins with `C:\Windows\System32\config\systemprofile`, which is not Omar's folder. A path inside another account's folder shows that the tool that wrote `sshClientPath` expanded the variable. The technician rewrites the value as `REG_SZ` with the literal text `%LOCALAPPDATA%\` at the start, then reads it back from the registry to confirm that it stayed unexpanded. Omar quits and reopens Claude Desktop, since a running app can keep using the old client after the path changes.